**Wrapping a render farm behind MCP**

An animation studio runs a render farm with its own job API: submit a scene, receive a job number, ask for status later. Tobias, the pipeline engineer, wants a Model Context Protocol (MCP) tool in front of the farm and wonders how to represent overnight batches of frames.

The MCP Tasks extension, defined in SEP-2663 (created 2026-04-27), suits this work. A task is a durable state machine that tracks a request's execution so that the client can poll it and fetch the result afterward. The proposal names expensive computations and batch processing requests as good uses for tasks and says they map naturally onto external job APIs. The farm's submit-then-check rhythm already matches how a task behaves.

SEP-2663 is Final and kept as a historical record; the current MCP specification holds the binding requirements.